**How to run 1:1s from Claude with Windmill HR**

A 1:1 is a one-on-one meeting between two colleagues. Managing these meetings is one of four headline jobs of Windmill HR, a listing in the Claude marketplace at claude.com/marketplace/plugins/windmill-hr. The other three are drafting performance reviews, sending pulses (Windmill's pulse surveys) and collecting feedback, and all four happen in Windmill without the user leaving Claude.

1. **Add the connector.** The listing page carries an "Add to Claude" link, which opens in a new tab.

2. **Set up the meeting series.** Ask Claude to create a recurring 1:1. The connector supports recurring meetings, and `one-on-ones_create` is among its listed tools.

3. **See what is coming up.** Ask about upcoming meetings. The remaining 1:1 tools on the listing are `one-on-one-events_next`, `one-on-one-events_query` and `one-on-ones_calendar_query`.

4. **Prepare the agenda.** The connector can prepare a shared agenda and update it later.

5. **Keep personal observations separately.** An agenda is shared, while a private note is visible only to the person who wrote it. Windmill HR supports private notes as running notes about colleagues, kept so that they are ready when review season arrives. A thought that belongs in the conversation goes on the agenda, and one meant for your own later reference goes in a private note.

Beyond the 1:1 tools, the connector also lists `help_center_search`, `help_center_page_load` and `load_resources`.